Log fields and their values, Neon documentation resources, and Neon auth configuration each have named tools that Claude can call. Logs are covered by `list_log_fields` and `list_log_field_values`, docs by `list_docs_resources` and `get_doc_resource`, and auth by `get_neon_auth_config` and `configure_neon_auth`; a further tool is called `fetch`. All seven come with the Neon connector, listed in the Claude marketplace on claude.com.